Character positions are how the Claude API locates a quote within a plain text document, such as one sent from C# with `PlainTextSource` and citations enabled. An app that shows readers where a statement came from gets the passage in `CitedText` and the range in `StartCharIndex` and `EndCharIndex`. In the C# SDK, these three properties belong to `CitationCharLocation`.

```csharp
foreach (var citation in text.Citations ?? [])
{
    if (citation.TryPickCitationCharLocation(out var loc))
        Console.WriteLine($"[{loc.StartCharIndex}, {loc.EndCharIndex}] {loc.CitedText}");
}
```